Last month Hana, an Owner on an Enterprise plan, let Claude Code cloud sessions accept keys from anyone as a quick fix. Now she wants only her company's Claude Console organization allowed.

If **Organization settings > Capabilities** shows the **Trusted organizations for sandboxes** list, it allows keys from named organizations only. Hana follows three steps:

1. She adds the Console organization to **Trusted organizations for sandboxes**.
2. Because **Allow API keys and sign-ins from any organization** is on, she turns it off and waits about 15 minutes.
3. She starts a new session to apply the list.

Sessions that start or resume before those 15 minutes pass can keep using unlisted organizations' keys until they stop. She lists only organizations she trusts, since malicious code in a sandbox could send data to them. On Pro, Max, and Ultra, the page is **Settings > Capabilities**.